A developer maintains a booking app for a kayak rental business. Customers currently leave the app to find an email and sign a waiver, and he wants them to sign without leaving. Propper, a Claude marketplace plugin for e-signature agreements, lists a skill named `embed-signing-in-your-app` that helps build e-signature into an application. It covers authenticating against the API, the programming interface his code would call. It also covers creating an agreement and placing fields from code. The part that answers his problem is letting a user sign inside the application's own UI, its user interface, instead of leaving for email. With that in place, the waiver would be signed on the booking app's own screens.